**Q: If a new requirement matches none of our policies, am I right that `policy-diff` can still conclude we don't need to write one?**

A: Yes, that is one of the options it lays out. The `policy-diff` skill of the regulatory-legal plugin in Anthropic's claude-for-legal repository has Claude pull unmatched requirements into a separate block headed "New policy needed", with three choices:

```markdown
### New policy needed

Requirement [N]: [requirement]

No existing policy covers this. Options:
- Draft new policy (suggested owner: [whoever owns the closest topic])
- Add to existing [related policy] as a new section
- Determine this doesn't need a policy (one-off compliance, not ongoing)
```

The third choice fits a one-off compliance task with no ongoing obligation. The other two are a fresh policy, with whoever owns the closest topic suggested as owner, or a new section inside a related policy you already have.